A designer is mocking up a project-coordination board that her team will show inside Claude. She needs the exact numbers behind three levels of drop shadow so her mockup matches what will ship.

The board is an MCP App, an interactive interface in Claude's conversational flow, and the host client automatically gives it shadow tokens as CSS custom properties. Three of them are two-layer shadows:

* `shadow-sm`: `0 1px 3px 0 rgba(0, 0, 0, 0.1), 0 1px 2px -1px rgba(0, 0, 0, 0.1)`
* `shadow-md`: `0 4px 6px -1px rgba(0, 0, 0, 0.1), 0 2px 4px -2px rgba(0, 0, 0, 0.1)`
* `shadow-lg`: `0 10px 15px -3px rgba(0, 0, 0, 0.1), 0 4px 6px -4px rgba(0, 0, 0, 0.1)`

She enters both comma-separated layers for each level. The developers then reference the tokens by name, for example `var(--shadow-md)`.